**Token counting estimates cost from dimensions**

Token counting, a Claude API endpoint, derives an image's token cost from its dimensions and does not fully process the image. Its success therefore says little about acceptance. The image may still fall outside the request limits of the Messages API, so the same file can be counted without complaint and then rejected when you send it for a response.